**Limits on `texts` and `input` for Voyage AI**

The `texts` argument of Voyage AI's Python `embed()` method and the `input` field of its HTTP API both carry the list of strings to embed, and they have the same limits. Anthropic's Claude Cookbooks embeddings guide, describing the limits as current when it was written, sets the maximum list length at 128. The total number of tokens in the list is capped per model: at most 320K for `voyage-2` and at most 120K for `voyage-code-2`.